Windows path-length limits prompted two changes to how Claude Desktop laid out new Cowork sessions in third-party (3P) deployments. On 2026-08-17, v1.32352.0 cut the length of session folder names, which meant scripts looking for the `local_` prefix needed to recognize the new names too. A day later, v1.32885.1 trimmed paths further by putting Claude Code transcripts in a short, fixed-name folder, once bundled Claude Code 2.1.234 supported that. Neither release touched Cowork sessions that already existed.